When the same kind of deferred-work marker keeps turning up across ported code, Anthropic's Claude Code Migration Kit puts the blame on the migration rulebook. Claude's job in that case is to queue a rulebook amendment for the user. The instruction, which calls a recurring pattern among `BUG(port)`, `TODO(port)` and `PERF(port)` markers a "rulebook indictment", is part of the post-parity burndown prompt, `prompts/06-post-parity.md`.